# Which OAuth Field Fits Which Situation? Claude Desktop Managed MCP Servers

When a remote managed MCP server in the Enterprise Admin Console has **OAuth** set to **Bring your own client**, several fields handle particular traits of the identity provider (the OAuth service where users sign in) or of your devices. Find your situation and set the matching field.

| Situation | Field | What to do |
| - | - | - |
| The identity provider publishes no discovery document | **Authorization URL** and **Token URL** | Enter both HTTPS endpoints, never only one. The console hides the pair when **Tenant ID** or **Authorization server** is set. |
| The client is a single-tenant Microsoft Entra app | **Tenant ID** | Enter the Directory (tenant) ID and fill in **Scope** too. |
| The Entra tenant is GCC High or DoD | **Authorization server** | Keep **Tenant ID** empty and enter `["https://login.microsoftonline.us/<tenant-id>/v2.0"]`. |
| Devices have the OS identity broker | **Sign-in flow** | Choose **OS identity broker (WAM / Company Portal)** in place of the default, **System browser**. The field is shown only after **Tenant ID** is entered. |
| The registered redirect URI uses `localhost` or a port other than `53280` | **Callback host** and **Callback port** | Copy the host and port from the registration. For Microsoft Entra ID, which accepts any loopback port, both stay empty. |
| Sign-in completes from a host that differs from the authorization URL's, and `main.log` names a rejected referrer host | **Additional redirect referrer hosts** | Enter that hostname, with spaces between several. |
| Users should be connected without a click | **Auto-connect** or **Auto-connect with your identity provider** | Turn on one switch and fill in the fields that it requires. Claude Desktop 20.10192.0 or later is needed. |